The Code Modernization plugin's early-access live progress pane finds the modules changed in an uplift, one of the plugin's ways of modernizing a system, by comparing the working copy with the legacy tree on file name and size. It uses the file API alone and runs no program inside either tree. The comparison misses an edit that leaves a file exactly the same size, but a test run in the module or a write during the session shows the change.